`SELF_SIGNED_CERT_IN_CHAIN` and `UNABLE_TO_GET_ISSUER_CERT_LOCALLY` are OpenSSL codes that appear in Claude Code's SSL certificate errors, and the wording of those errors differed in older versions. Before v2.1.361, the `SELF_SIGNED_CERT_IN_CHAIN` message started with `Unable to connect to API: Self-signed certificate detected`. Before v2.1.273, the messages for both failures stopped at `Check your proxy or corporate SSL certificates`, and they included neither the OpenSSL code nor the hint about `NODE_EXTRA_CA_CERTS`.